**Claude Models on Google Cloud (Anthropic managed): checking the EFS dialog**

Claude Models on Google Cloud (Anthropic managed) presents the **Connect storage** dialog for Enterprise Frontier Safeguards (EFS, beta) with two recognizable traits. It skips the question about a storage provider, and it fills in a project number, namely that of the project whose organization will use the bucket. Any departure from this tells you that you're in the wrong organization. To correct it, open the Claude Console from that project.